Two deployments of a real-estate listing writer share one configuration file. One calls the Claude API and the other goes through Amazon Bedrock, and the maintainer wants a lookup table of model names for each.

For models of the Claude 4.6 generation and later, Amazon Bedrock puts `anthropic.` in front of the dateless name:

```text
anthropic.claude-{name}-{major}[-{minor}]
```

The Bedrock column can hold `anthropic.claude-sonnet-4-6`, `anthropic.claude-sonnet-5`, `anthropic.claude-opus-4-7`, `anthropic.claude-opus-4-8` and `anthropic.claude-opus-5`. As on the Claude API, major-version releases have no minor segment.

One row breaks the pattern. Claude Opus 4.6 still has a `-v1` suffix on Bedrock, so its entry reads `anthropic.claude-opus-4-6-v1`.

These values are base model IDs. A request to the `bedrock-runtime` endpoint takes an inference profile ID, which is the base ID with a prefix such as `global.` or `us.` added.